**Q: Python, first page of a PDF to PNG, pypdfium2. How?**

Load the document, take page index 0, render it to a bitmap, convert that to a PIL image and save it. Anthropic's PDF skill reference in anthropics/skills uses these steps:

```python
import pypdfium2 as pdfium
from PIL import Image

pdf = pdfium.PdfDocument("document.pdf")
page = pdf[0]  # First page
bitmap = page.render(
    scale=2.0,  # Higher resolution
    rotation=0  # No rotation
)
img = bitmap.to_pil()
img.save("page_1.png", "PNG")
```

Pages are indexed from zero, so `pdf[0]` is the first one. In `page.render()`, `scale=2.0` produces a higher-resolution image and `rotation=0` leaves the page unrotated. The `to_pil()` call turns the bitmap into a PIL image, whose `save` method writes the file.